Halfway through a background Claude Code run, Ingrid remembers that the new billing endpoint also needs tests. She wants to pass that along, and check usage, but fears that any message will cut off the work in progress.

Replies sent from the peek panel in agent view (`claude agents`, then `Space` on a row; research preview) don't interrupt a working session's response. Her note about tests joins the session's message queue and takes effect when queued input does. Four commands run right away: `/model`, `/effort`, `/rename`, and `/usage`, so her usage check needs no wait.

Other commands wait for the turn to end, even ones that run as soon as they're typed at a session's own prompt. One reply is special: exactly `/stop` stops the session at once.